An engineer has exported a user's account data two weeks early, and the account manager wants to email the file now and close the ticket. Nobody has yet confirmed who asked or reviewed what the file contains.

Under the dsar-response skill in the privacy-legal plugin of Anthropic's claude-for-legal repository, that file belongs with the substantive response letter, Step 5b of a Data Subject Access Request (DSAR). This letter is the actual disclosure, deletion confirmation or portability export. It goes out by the statutory deadline, or by the internal SLA (the team's own response time) if that is tighter. It goes out only after identity verification is complete and both the Step 3 data location and the Step 4 exemption analysis are done. The export therefore waits for those steps and for attorney approval, since sending may waive exemptions.